**Decision guide: is it safe to turn on this Claude Desktop setting yet?**

A setting in the `desktop` block of a Claude apps gateway policy in `gateway.yaml` can depend on two versions: Claude Code on the gateway server and Claude Desktop on members' machines. Claude Desktop's managed configuration reference gives the release that first reads each key.

**You want `userPluginMarketplacesEnabled` or `userPluginUploadsEnabled`.** Confirm Claude Code v2.1.260 or later on the server and Claude Desktop 1.37937.0 or later on the machines.

**You want `microsoftAuthBroker: required`.** The server needs v2.1.281 or later. Wait until every member's Claude Desktop supports the value, because a release that predates `required` reads it as `disabled`.

**You want `orgPluginSettings`.** The gateway serves it as an array. Claude Desktop releases before 1.15200.0 ignore that form and enforce no plugin tool policy, so update the machines before you count on it.

**You want `relaunchEnforcementHours`.** This key shortens the default 24 hours that an open Claude Desktop waits before showing a restart dialog for a changed policy, and `0` brings the dialog up as soon as the change is found. It takes v2.1.260 or later on the server and Claude Desktop 1.40609.0 or later.

**You want one of the other version-gated keys.** Check the server:

- v2.1.281 or later for `blockReadsOutsideWorkingDirectories`, `disableBypassPermissionsMode`, `configRecheckIntervalMinutes`, `sshClientPath`, and the `continuousAccessEvaluation` field of a Microsoft 365 `managedMcpServers` entry
- v2.1.293 or later for `sshTransport`

A gateway that boots cleanly tells you nothing about the versions on members' machines. With `microsoftAuthBroker: required` and `orgPluginSettings`, an older Claude Desktop ends up without the behavior you configured, so update those machines first.